# How to save a first-week plan request as a skill in Claude

A skill in Claude is a saved set of instructions for one task, run in a chat by typing `/` and the skill's name. An HR team that has drafted a good first-week plan for a new hire can keep that request as a skill, because the next hire needs the same plan with different details.

1. Stay in the chat where the plan was drafted. The message that creates the skill is sent there, and it turns that conversation into something repeatable.
2. Send a message that names the skill and describes its job:

```
Turn this request into a skill called first-week-plan. It should ask for the new hire's name, role, location, and start date, build the plan from our onboarding template, the hiring manager's notes, and the leave addendum for that location, mark anything still to confirm, cite the files it used, and list assumptions at the end. It should not send invitations or messages.
```

3. Save the skill when Claude finishes. If skills are off for you, keep your original request and reuse that text instead.
4. Test it once by opening a new chat in the HR project, typing `/first-week-plan` with the same details, and comparing the two plans.

The message in step 2 can be adapted to other routine requests. It sets a name, lists the inputs to collect, points to the files to build from, says how to treat gaps, citations and assumptions, and rules out certain actions.

In this example, `/first-week-plan` drafts a new hire's first-week plan from the team template and creates it as a doc. Its instructions tell it not to send invitations or messages.